An integrations engineer has hooked several internal tools up to claude.ai and wants to see how many different ones each colleague actually touches. A colleague insists she used more tools than the report shows.

The number he is reading is `chat_metrics.distinct_connectors_used_count` from `GET /v1/organizations/analytics/users`, the List User Activity endpoint available on a Claude Enterprise plan to API keys with the `read:analytics` scope. It counts the distinct claude.ai connectors a user used, but two kinds of calls are left out: calls whose connector could not be identified, and every call from an organization with zero data retention. An unidentified call can therefore explain her lower figure. The field is also approximate (typical error under 2%) when `starting_date` requests a range, and null on aggregated rows where a distinct count cannot be computed.